**An agent that never waits more than a couple of minutes**

For sessions in which each request follows the last immediately or after two minutes, Anthropic's triage measurements on Claude Sonnet 5.5 showed the 1-hour prompt cache to be the dearer option. Its higher write price predicts a gap of about 20%. The measured gap averaged 19% without pauses, varying from 3% to 32% over three runs, and stayed between 21% and 24% in every run with 2-minute pauses. The setting that delivered those lower costs was the 5-minute prompt cache.